On Claude Platform on AWS, Anthropic is the data processor and the retention policy matches that of the first-party Claude API. Zero data retention (ZDR, in the sense of Anthropic's Legacy ZDR arrangement) is available on request, and your Anthropic account representative is the person to contact to enable it. With ZDR, prompts and responses are not stored at rest after the API response is returned, except where needed to comply with law or combat misuse.